**`bootstrapHeaders`**

`bootstrapHeaders` is a Claude Desktop key, available since version 1.32885.1, holding an object that maps header names to values. The app sends these HTTP headers on every config fetch from the bootstrap server, an organization's HTTPS endpoint for per-user configuration. Use it instead of embedding `user:pass@` in the URL. Values are masked in diagnostics and telemetry. If `bootstrapOidc` (the OpenID Connect provider key) is unset, the headers count as sufficient authentication and no per-user sign-in is required for the fetch. Set it in an MDM profile or the local configuration file.

```json
{ "bootstrapHeaders": { "Authorization": "Bearer <token>" } }
```